**Credentials for IAM Identity Center users**

People who reach their AWS account through IAM Identity Center have a matching way to supply credentials to Claude Code on Amazon Bedrock. The sign-in happens in a browser, goes through IAM Identity Center, and yields temporary credentials rather than a saved IAM user access key. Among the credential methods in the manual Amazon Bedrock setup, this one is the SSO profile, which `aws configure sso` creates if you do not have one yet.